Every time the team behind a wine cellar inventory app adds a function to its local Model Context Protocol (MCP) server, someone edits a file of hand-built mapping code that turns the server's objects into something Claude accepts. The app starts the server over stdio and holds that connection itself.

The Anthropic SDK ships client-side MCP helpers for exactly this setup. They are functions that convert between MCP types and Claude API types, so the mapping file can go away. They suit any app that manages its own MCP client connection, whether for local stdio servers, prompts or resources.

The helpers do not replace the MCP client. They work alongside an MCP SDK for your language, so install both packages. For this TypeScript app, that means the Anthropic SDK plus the TypeScript MCP SDK:

```bash
npm install @anthropic-ai/sdk @modelcontextprotocol/sdk
```